A finance clerk compares shop-floor output with the ERP, the plant's business system, and finds dozens of work orders that appear in one and not the other. Before chasing each one, she should look at the dates each file covers. The "absent is not zero" guidance in Anthropic's Claude for Manufacturing plugin states that "windows that do not overlap cannot be joined." Its example is a production export covering 1–31 August set against an ERP pull covering 1 August–3 September. Joining those two will manufacture mismatches out of nothing, since the production file has no records for the September days. The plugin's skills are told to check window overlap before anything else, and the guidance gives the reason: it explains most large mismatch counts.